**Staying one version back after a refusal**

*I'd prefer a declined request to land on the closest earlier release. Possible on Claude Fable 5.2 and Claude Opus 5.6, or is it Opus 5 and 4.8 only?*

Both of those models have a third option, and it is the neighbor you want. Claude Fable 5.2 permits `claude-fable-5-1`, and Claude Opus 5.6 permits `claude-opus-5-5`. The full sets of permitted fallback models are:

- Claude Fable 5.2: `claude-fable-5-1`, `claude-opus-5`, `claude-opus-4-8`
- Claude Opus 5.6: `claude-opus-5-5`, `claude-opus-5`, `claude-opus-4-8`

These sets apply to entries in a `fallbacks` list and to retries that redeem fallback credit. The extras aren't interchangeable: `claude-fable-5-1` isn't permitted for Opus 5.6, and `claude-opus-5-5` isn't permitted for Fable 5.2.